# Review: a team's Claude Code runbook after upgrading to 2.1.359

A teammate submitted these runbook lines. The team runs Claude Code 2.1.359, released January 5, 2027.

```text
1. WebFetch waits up to 30 seconds when a site doesn't accept a connection.
2. To drop a plugin, run `claude plugin uninstall`. Nothing else to check.
3. Typos in concurrency variables have to be found by eye.
4. On macOS, let sandboxed Bazel servers keep running between tasks.
```

**Line 1 is out of date.** WebFetch, the tool that Claude uses to fetch web pages, had its limit for this case cut to 10 seconds in 2.1.359. Please update the number, and add that setting `CLAUDE_CODE_WEBFETCH_SILENCE_MS` replaces the limit.

**Line 2 is incomplete.** The project's `.claude/settings.json` may still enable the plugin after an uninstall. The release made `claude plugin uninstall` report this and explain how to disable the plugin just for yourself. Tell readers to look at the command's output.

**Line 3 should point to a command.** `claude doctor` was improved to name an invalid value in either of these variables:

```text
CLAUDE_CODE_MAX_CONCURRENT_SUBAGENTS
CLAUDE_CODE_WORKFLOW_MAX_CONCURRENT_AGENTS
```

Suggested wording: "After changing either variable, run `claude doctor`."

**Line 4 should be removed.** A Bazel server that Claude starts in the macOS sandbox keeps a developer's own builds offline while it is left running. Version 2.1.359 began telling Claude to shut that server down, so this line asks for the opposite of what Claude Code instructs.